**I've now taken part in a couple of Anthropic Interviewer studies. Each one is analyzed in isolation, isn't it?**

Don't count on that. Under the terms for Anthropic Interviewer sessions completed on or after September 29, 2026, Anthropic may analyze your responses together when you participate in more than one study. The reason is to understand how perspectives change over time, which requires looking at answers from different studies side by side. Anthropic Interviewer is Anthropic's research survey tool on consumer products such as Claude Free, Pro, and Max. For a session completed at another time, a separate Anthropic Privacy Center article describes how your responses are handled.